**My PHP unit test says the tool doesn't contain the caller I just set**

*I'm fairly new to PHP enums. I call `withAllowedCallers()` with `AllowedCaller::DIRECT`, read `allowedCallers` back, and compare it with the same case. It matched before I upgraded the Claude PHP SDK to v1. Now it doesn't, and no error appears.*

What the object stores has changed. In v1 of the Claude API PHP SDK, which uses API version `2026-10-21`, an enum case handed to `with()` or to a setter such as `withAllowedCallers()` is kept as the case's value. Earlier versions held on to the case object exactly as you passed it.

Your test now compares a value with a case. That comparison is false, and nothing throws, so the assertion result is your only clue. Compare with `AllowedCaller::DIRECT->value` instead.